**Pairing session: "My token works somewhere, so why not here?"**

Two engineers are working on an app that uses Linked billing, part of Claude Platform OAuth, which is in beta.

**Noor:** My status check, `GET /v1/user_profiles/{id}`, returns `401`. The token is fresh.

**Elias:** A missing or invalid credential is one cause of `401`. The other is the scope. The token comes from Workload Identity Federation, and its federation rule has to grant `workspace:developer`. That scope is the default, so see whether someone changed the rule.

**Noor:** Someone did. With that fixed, I get `403`.

**Elias:** Then look at who is calling. The caller must be the operator service account of the app whose client ID you put in `oauth_app_id`. Is that the right app's ID?

**Noor:** It's our other app's. Would the correct ID always clear the `403`?

**Elias:** Not always. The right account still gets `403` if the token it presents is limited to one session. The unlink endpoint, `POST /v1/user_profiles/{id}/unlink`, uses `401` and `403` under exactly the same conditions.

**Noor:** Good. Next I'll use this account to read each customer's usage from the Usage and Cost Analytics API.

**Elias:** Use something else for that. The API needs an Admin API credential, for example an Admin API key or an OAuth access token carrying `org:admin`. The operator account's rule gives `workspace:developer` by default, not `org:admin`.

**Noor:** I could add `org:admin` to the rule.

**Elias:** Don't. That scope isn't limited to usage reports. It covers the whole Admin API.